**Q: I assumed Claude's bash tool was the sandbox. Isn't that what I'd use to let Claude crunch a dataset in Python and then fix a config file?**

The sandboxed container belongs to a different Messages API tool. The code execution tool is the one that lets Claude run Python and Bash code inside a sandboxed container, so it fits the dataset work.

The bash tool does something else: Claude requests shell commands, and they run in a bash session that keeps its state from one command to the next.

Fixing the config file is a job for a third tool. The text editor tool, which Anthropic defines, lets Claude view, create and edit text files.